The `x-api-key` header carries the Compliance Access Key in a cURL call to Anthropic's Compliance API Activity Feed. In the request below, the key is read from the environment variable `ANTHROPIC_COMPLIANCE_ACCESS_KEY`, `anthropic-version` is `2026-10-21`, and the URL-encoded parameters ask for Security posture activities from 2026-10-20 onward, oldest first, with a `limit` of 5000.

```bash
curl --fail-with-body -sS -G \
  "https://api.anthropic.com/v1/compliance/activities" \
  -H "x-api-key: $ANTHROPIC_COMPLIANCE_ACCESS_KEY" \
  -H "anthropic-version: 2026-10-21" \
  --data-urlencode "activity_types[]=org_security_control_attestation_updated" \
  --data-urlencode "created_at.gte=2026-10-20T00:00:00Z" \
  --data-urlencode "order=asc" \
  --data-urlencode "limit=5000"
```